**Q: A colleague told me that writing something like "you must call Y first" in a tool description can get an MCP server failed at Anthropic Directory review. Is that true?**

Your colleague is right. The `build-mcp-server` skill's tool-design reference, in the `mcp-server-dev` plugin, says that descriptions in a server submitted to the Anthropic Directory must not instruct Claude how to behave. Its examples are "always do X", "you must call Y first", overriding system instructions and promoting products. Reviewers treat such text as prompt injection, and the criterion is pass/fail.

A second pass/fail rule also concerns descriptions. If a tool accepts freeform API endpoints or params, its description must reference the target API's documentation.